**Briefing for a product owner: Fable or Mythos on Amazon Bedrock with Resumable Messages**

Your team proposes to run long generation jobs on Amazon Bedrock with a Fable or Mythos model, using Resumable Messages so that a paused turn can continue in a further request. Four points affect the plan.

**Model choice.** Three versions of each family support the feature:

| Fable | Mythos |
|---|---|
| `claude-fable-5-2` | `claude-mythos-5-2` |
| `claude-fable-5-1` | `claude-mythos-5-1` |
| `claude-fable-5` | `claude-mythos-5` |

**Where it runs on Bedrock.** The feature is in beta on Amazon Bedrock and on Amazon Bedrock (bedrock-runtime). Neither offers it in AWS GovCloud. If the jobs go through bedrock-runtime, they have to call InvokeModel, because Converse doesn't support Resumable Messages. Ask the engineers which of the two operations the current code uses.

**Terms.** Beta status has a contractual side. The feature is provided under your agreement with Anthropic, for example the [Commercial Terms of Service](https://www.anthropic.com/legal/commercial-terms), and under the Beta Services section of the [Service Specific Terms](https://www.anthropic.com/legal/service-specific-terms). The beta header is `resumption-2026-10-08`.

**Budget basis.** A job that pauses several times is several billed requests. The unit of billing is the request: each one served as part of the turn is charged, and a retry is charged like any other. Model pricing lists the rates of each model, but Bedrock is a cloud platform, so take the figures for the estimate from cloud platform pricing.